**When sessions share the identity that reads the Agent Proxy's secrets**

Sessions' cloud calls can run as the very identity that Claude Code's self-hosted Agent Proxy uses to fetch values from AWS Secrets Manager or Google Cloud Secret Manager. In that setup, put the cloud's limits in place (AWS or Google Cloud, as applicable), and leave the secret manager's host, along with other risky hosts, out of the entry that provides the identity. The sharing occurs when the proxy has an `identity: aws_credentials` entry on AWS or an `identity: gcp_access_token` entry on Google Cloud.